**Who handles billing on Claude Team and Enterprise plans?**

*I was just made an Admin on our Claude Team plan so I could update our payment method and add seats, but I can't seem to do either. Is something broken?*

Nothing is broken; the Admin role doesn't include billing permissions. On Claude Team and Enterprise plans, viewing or paying invoices and adding or changing billing methods are limited to Owners and the Primary Owner. Users and Admins can do neither. Adding seats is narrower still, because provisioning new seats belongs to the Primary Owner alone, and even an Owner can't do it. Becoming an Owner would let you update the payment method, but the seat request has to go to your Primary Owner.